**The shared upstream credential in a Claude apps gateway**

A Claude apps gateway, by default, uses a single shared upstream credential, the one it presents to the model provider, for all the inference it forwards. As a result, the provider's bill attributes every request to that credential and does not break spending down by individual developer. Amazon Bedrock offers an exception: the gateway's per-developer AWS cost attribution changes how the bill assigns costs there.